`WithConfigQuiet`, in the `option` package of the Anthropic Go SDK, suppressed a warning that v1 logged. The Go SDK v2, which uses Claude API version `2026-10-21`, no longer logs that warning. As a result, `option.WithConfigQuiet` now does what `option.WithConfig` does, and it is deprecated.